**Q: My plan for evaluating advisors on Claude Sonnet 5.6 is to parse each piece of advice from the response and grade it with a script. Feasible?**

That plan won't work as described. With the advisor tool, which is in beta, the advice for Claude Sonnet 5.6 comes back encrypted in a block of type `advisor_redacted_result`, and application code can't read it. Your script would have no advice text to grade, so base the evaluation on something readable, such as the answers that Claude Sonnet 5.6 gives.

Limit the comparison to accepted advisors: Claude Mythos 5.2, 5.1 and 5, Claude Fable 5.2, 5.1 and 5, Claude Opus 5.6, 5.5 and 5, and Claude Sonnet 5.6 itself. Any other advisor makes the request return a 400 error.